**Q: I'm writing a Rust chatbot on top of an MCP server. What shape does a tool need before I can send it to Claude's Messages API?**

A Model Context Protocol (MCP) tool has to be converted into the form that the Messages API declares. The Rust client in MCP's "Build an MCP client" tutorial uses a small struct named `ToolDefinition` for this:

```rust
#[derive(Serialize, Clone)]
struct ToolDefinition {
    name: String,
    #[serde(skip_serializing_if = "Option::is_none")]
    description: Option<String>,
    input_schema: Value,
}
```

There are three fields. `name` is a plain string, and `input_schema` is a raw `serde_json::Value`. `description` is optional, and the `skip_serializing_if` attribute leaves the key out of the JSON altogether when the value is `None`. The client keeps one `ToolDefinition` for each tool that the server advertises.